A school-timetable generator unlocks its download link once the agent is finished. Version one of the polling loop never unlocked anything. Version two unlocked too early, on a half-built timetable.

Both bugs come from reading Claude Managed Agents (beta) session statuses too simply. The first loop waited for `terminated`, which appears only after an unrecoverable error or after archiving; a session that completes its work goes `idle`. The second loop accepted any `idle`, yet a session can be `idle` while a workflow run is still open. In the Python SDK the status is read like this:

```python
retrieved = client.beta.sessions.retrieve(session.id)
print(f"Status: {retrieved.status}")
```

The generator should treat `terminated` as an ended session and not as success, and treat `idle` as one signal that still leaves the question of open workflow runs to be checked.